A solo developer maintains the booking system for a chain of climbing gyms. She has a large job ahead that will not fit in one afternoon. She hasn't broken it into steps, and she knows her description of it has gaps. Must she write out a full plan before getting help?

According to Anthropic's product page, Claude Code does that part itself. Claude Code, Anthropic's coding product, builds the plan for a task, asks clarifying questions, and handles work that runs for hours or days. Each point matches one of her worries. She describes what she wants, and Claude Code builds the plan. Where her description is unclear, it can ask her a clarifying question. The length of the job is also within its stated range, which extends to multi-day work such as a migration.